`anthropic-version` and `anthropic-workspace-id` are the two headers listed for the Cancel a Message Batch endpoint of the Claude API, `POST /v1/messages/batches/{message_batch_id}/cancel`. Each takes a string value and each is optional. In curl they are passed with `-H`, as in these two lines from a cancel request on Claude Platform on AWS:

```bash
-H 'anthropic-version: 2026-10-21' \
-H "anthropic-workspace-id: $ANTHROPIC_AWS_WORKSPACE_ID"
```